The Enterprise Admin Console, as the place where a device gets its configuration, causes plugins in a Claude Desktop SSH remote session to run on the host without their hooks. Other setups have the same result. One is the Claude API as the inference provider, and another is Code sessions that get `code` (not `cli`) settings from a Claude apps gateway. Hooks also stay on the device when its Claude Code managed settings keep Claude Code from running them there, for example with `allowManagedHooksOnly` or with a `strictKnownMarketplaces` list that doesn't allow the plugin's marketplace.